**Continuity in a Zoom RTMS connection**

A client for Zoom RTMS holds two WebSockets open, one for signaling (control) and one for media (data). The manual WebSocket example in the partner-built Zoom plugin's RTMS skill, in anthropics/knowledge-work-plugins, shows three techniques that deal with continuity: heartbeats, reconnection and silence padding.

Heartbeats are started by the server. It sends KEEP_ALIVE_REQ, `msg_type` 12, as a ping, and the client's pong is KEEP_ALIVE_RESP, `msg_type` 13. The pair is identical on the signaling and media sockets. In the example, the reply echoes the timestamp of the request:

```javascript
mediaWs.send(JSON.stringify({
  msg_type: 13,               // KEEP_ALIVE_RESP
  timestamp: msg.timestamp
}));
```

When a socket closes, the example first checks the close code. Code 1000 signals an intentional close, and no reconnection follows. Any other code schedules a retry with exponential backoff: the delay starts at 1000 ms and is updated by `retryDelay = Math.min(retryDelay * 2, 30000)`. Successive waits are thus 1000, 2000, 4000, 8000 and 16000 ms, and 30000 ms from then on. Errors are only logged, on the reasoning that the connection will close afterward and the close handler will reconnect.

The third technique concerns recorded audio. To keep playback continuous, the example stores the latest `msg.timestamp` for each stream and compares it with the next audio message. A difference below 500 ms is left alone. At 500 ms or more, it writes `Math.floor(gap / 20)` silent frames, each made with `Buffer.alloc(640)` and representing 20 ms of 16kHz mono sound, and only then writes the new audio decoded from base64. A gap of exactly 500 ms yields 25 such frames.